**How to prepare code that finds and downloads Zoom clips**

These steps follow the guidance in `clips.md`, the Zoom Clips API reference in the rest-api skill of the partner-built Zoom plugin for Claude.

1. Start from the canonical definitions. The reference points to the OpenAPI JSON at https://developers.zoom.us/api-hub/clips/methods/endpoints.json and lists `https://api.zoom.us/` as the base URL.

2. Pick the operations. Listing, inspecting and downloading clips involve three GET endpoints:

```
GET /clips
GET /clips/{clipId}
GET /clips/{clipId}/download
```

The first lists all clips and has the operation ID `GetUserClips`. The second, `GetClipById`, gets one clip identified by `{clipId}`. The third, `downloadClip`, downloads a clip. Note that `downloadClip` begins with a lowercase letter, unlike the other two IDs.

3. Take path names from the right place. Use `clips.md` to discover endpoints. The skill's `examples/` folder is there for orchestration patterns and should not be treated as the canonical record of path names.

4. Check scopes before writing the implementation. According to the reference, scope names in the Zoom Clips API are defined per operation and frequently use granular names. Open the Zoom API Hub operation page for each of the three operations and confirm the exact scopes there, rather than assuming that a scope found for `GetUserClips` also applies to `downloadClip`.